Displaying an incoming chat message in a Zoom Video SDK for Web app takes its text, author, recipient and time. These arrive together in one payload: `message` holds the text, `sender` is `{ userId, name, avatar }`, `receiver` is either `{ userId, name }` or `'everyone'`, `timestamp` is Unix time, `id` identifies the message, and the boolean `isPrivate` flags a private one. The app gets this payload by listening on the main client for `chat-on-message`.

```javascript
client.on('chat-on-message', (payload) => {
  if (payload.isPrivate) {
    console.log('(Private message)');
  }
});
```